The Claude GitHub App is the GitHub identity that Claude Tag gives to Claude. When Claude opens a pull request from a channel or a DM, the pull request is authored by Claude rather than by a person. An admin sets this up by linking GitHub once for the Claude organization and then choosing which repositories Claude can use in each workspace and channel.